**Listing versions gives me entries for every file in the store, which is a bit overwhelming. I only care about my formatting preferences note!**

Add the `memory_id` filter. In the Python SDK for Claude Managed Agents memory stores (public beta), the store ID is the first argument to `memory_versions.list`, and `memory_id=mem.id` limits the result to the history of that one memory:

```python
for v in client.beta.memory_stores.memory_versions.list(store.id, memory_id=mem.id):
    print(f"{v.id}: {v.operation}")
```

Here `mem` is the memory object for your note. Each `v` is a memory version, an immutable snapshot of one change. `v.id` is its `memver_...` ID, and `v.operation` is `"created"`, `"modified"` or `"deleted"`.